**Q: VoiceOver says nothing while I type in a text box on a Claude Slides slide. I'm on Chrome 151. Would switching to the desktop app fix it?**

Switching to Claude Desktop won't help, because the same problem occurs there. In Chrome versions 150 to 152 and in Claude Desktop, VoiceOver doesn't read text as you type it or move through it in a text box on a slide in Claude Slides, Claude's presentation editor. Chrome 151 falls within that range.

The fix is to use Chrome 153 or later, and to edit your slide's text boxes there when you need VoiceOver to read along.